**Would changing providers get past the beta label?**

A drone-mapping company wants an agent to spread flight-log analysis over many helper agents. The lead engineer sees a beta label on one platform and asks whether reaching Claude through a different cloud would give a generally available version.

It would not. Workflow runs in Claude Managed Agents, where the server executes a program that an agent wrote to run many agents, are in beta on each of the three supported platforms:

| Platform | Status |
|---|---|
| Claude API | beta |
| Claude Platform on AWS | beta |
| Claude Models on Google Cloud (Anthropic managed) | beta |

The beta header is `managed-agents-2026-04-01`. The company can choose among the three platforms for its own reasons and should record the feature as beta whichever it picks.